Sellers who need to research a company, prepare for a call, review their pipeline or draft an update to their customer relationship management (CRM) records can now do each of these with Claude. The plugin that Anthropic introduced for this sales work is named Salesforce in Claude.